**Q: It's a little annoying that Claude stops to ask me before adding a brand to QuickDesign's ad library. I obviously want the ads! Why can't it just add the thing?**

The QuickDesign skill in the claude-plugins-community repository tells Claude never to auto-add a missing brand to Spy Brands, QuickDesign's competitor ad library. The add must always be gated behind AskUserQuestion, even when you clearly asked for that brand's ads.

The skill gives several reasons. `quickdesign spy add` calls a paid endpoint that is auth-only and has no rate limit. Each add hits Meta Ad Library and inserts a row into a public database. A mistake is also hard to undo: a misadded brand needs manual cleanup until a `spy remove` command ships, and that command doesn't exist yet. The skill therefore has Claude get your explicit choice before it runs the add.